After switching a podcast-production assistant to run its tools concurrently, a developer wrote a handler that posts each result back to the Claude API the moment it finishes: one message for the guest bio, another for the episode stats, a third for the calendar. Each message opens with a short line of explanation.

That is the wrong shape for parallel tool use, where Claude calls several independent tools in one response. The application should run the calls concurrently, collect what they return, and send all the results back together in one user message. Inside that message the results go first, and any text comes after them.

The handler therefore needs two edits. It waits until all three tools have finished before sending anything, and it moves its explanatory line to the end of the single message.